**Decision guide: which item in "Claude for small business" fits your situation?**

The Claude Academy collection "Claude for small business" recommends three places to begin and adds a set of short tutorials. Match your need to the entry below.

*You want your team to work better with AI in general.* Choose "AI Fluency for small businesses". It builds practical collaboration skills in owners and staff using the 4D Framework, whose four Ds stand for Delegation, Description, Discernment, and Diligence.

*You want the Claude for Small Business plugin running.* Choose "How to install and use the Claude for Small Business plugin". It takes you from installation through reviewing the plugin's contents and customizing it to a first task, so you finish with a tailored plugin and that task done.

*You want to see plugin workflows in action.* Choose "Using Claude for your small business", the third of the recommended starting resources.

*You have only a few minutes and a narrow question.* Pick one of the tutorials, each between 4 and 7 minutes long:

- "Getting started with Claude" (5 min) for a first introduction.
- "Get started in Claude Cowork in three steps" (4 min) to begin with Claude Cowork.
- "Choosing between Claude Cowork or Chat" (5 min) when deciding between the two.
- "Choosing a Claude model for knowledge workers" (7 min) when selecting a model.
- "Getting started with connectors" (4 min) to begin with connectors.
- "Intro to Projects" (7 min) for an introduction to Projects.